**Why last night's renewal run left the certificate unchanged**

A server certificate with 45 days remaining is not replaced by the automatic renewal job of a Helm-deployed Claude Platform MCP tunnel (research preview), assuming default settings. The job acts only inside a window before expiry, 30 days unless changed, set by `serverCert.renewBefore`. Outside it, the daily run is a no-op. Timing comes from `serverCert.cronSchedule`, `0 0 * * *` in UTC by default. The command being run is `setup renew-cert`, and the CronJob, deployed only with programmatic access (Workload Identity Federation), is called the Helm `fullname` followed by `-cert-renew`.